**I reused `starting_at` and `ending_at` from my cost request for the project name lookup. Are those the right date parameters?**

They aren't. The cost request in the Usage and Cost Analytics API uses `starting_at` and `ending_at` with timestamps such as `2026-11-01T00:00:00Z`. The Claude Enterprise Analytics API endpoints that return project names, Get Chat Project Usage and Get Project Usage, take `starting_date` and `ending_date` instead.

For November 2026, send:

```
starting_date=2026-11-01
ending_date=2026-12-01
```

`ending_date` is exclusive, so the day you name there isn't part of the range. That's why a full month ends on the first day of the next month. This lookup supports reports grouped by project, which are in beta for Claude Enterprise organizations with access to project tags.